Luis maintains an in-house travel assistant and has started writing a separate request builder for each action: one for flights, one for calendar entries, one for email. A single builder is enough.

In the Model Context Protocol (MCP), version 2026-07-28, an application runs a tool (a function on the server) with a `tools/call` request. It is a JSON-RPC 2.0 message whose `params` hold the tool's `name`, its `arguments` and `_meta`. The arguments conform to the tool's `inputSchema`, the JSON Schema for its inputs.

```json
{
  "jsonrpc": "2.0",
  "id": 1,
  "method": "tools/call",
  "params": {
    "name": "searchFlights",
    "arguments": {
      "origin": "New York",
      "destination": "Barcelona",
      "date": "2027-06-15"
    },
    "_meta": {
      "io.modelcontextprotocol/protocolVersion": "2026-07-28",
      "io.modelcontextprotocol/clientInfo": {
        "name": "example-client",
        "version": "1.0.0"
      },
      "io.modelcontextprotocol/clientCapabilities": { "elicitation": {} }
    }
  }
}
```

Other tools, such as `createCalendarEvent` or `sendEmail`, are called the same way, with their own `name` and `arguments`.